**Reference card: measuring advisor tool usage before and after a request**

With the advisor tool, in beta on the Claude API, Claude Platform on AWS and Claude Models on Google Cloud (Anthropic managed), an executor model consults a higher-intelligence advisor model in the middle of generating. This card covers the Messages API version (tool type `advisor_20260301`).

**Before sending.** Token counting reports one number for such a request: the input tokens of the executor's first iteration. The advisor's tokens are absent from it. To approximate them, count the identical messages again with `model` changed to the advisor model, and read the result as rough.

| Environment | Call |
| --- | --- |
| Python | `client.beta.messages.count_tokens()` |
| TypeScript | `client.beta.messages.countTokens()` |
| Go, C# | `client.Beta.Messages.CountTokens()` |
| Java | `client.beta().messages().countTokens()` |
| PHP | `$client->beta->messages->countTokens()` |
| Rust | `client.beta().messages().count_tokens()` |
| CLI | `ant beta:messages count-tokens` |
| HTTP | `POST /v1/messages/count_tokens` |

**After the response.** Actual advisor usage appears in `usage.iterations`, in entries of type `advisor_message`. Batch processing supports the tool, and each batch item carries its own `usage.iterations`.

**Settings that disturb the numbers.** Context editing, which clears older content from a conversation, has two caveats:

- `clear_tool_uses` is not fully compatible with advisor tool blocks.
- `clear_thinking` with any `keep` value besides `"all"` shifts the transcript quoted to the advisor on each turn. Advisor-side caching (the `caching` field on the tool definition) then misses. Cost rises, while the quality of the advice stays the same. Setting `keep: "all"` holds that cache stable.